# The Analyst Handoff Template in Claude for Financial Advisors

Claude for Financial Advisors is an Anthropic plugin that gives financial advisors ready-to-run workflows for Claude Cowork. The workflows are skills written as plain instructions in Markdown and JSON, and they live in the GitHub repository anthropics/claude-for-financial-advisors. Anthropic describes the plugin as a reference implementation that is not actively maintained or monitored.

The prospect-intake skill includes a template called the analyst handoff, stored at `skills/prospect-intake/templates/analyst-handoff-template.md`. Its readers are the analyst team building the full proposal for a prospect. The prospect is not among those readers, and the template says so in its opening lines:

```markdown
# [Prospect Name] — Analyst Handoff
**Prepared:** [date] · **Advisor:** [name] · **Internal use only — not for prospect distribution**
```

The title takes the prospect's name, and the line beneath it records the date the handoff was prepared and the name of the advisor. The footer repeats the internal status and adds a routing statement:

```markdown
*Internal document for the analyst team building the full proposal. Does not route through /compliance.*
```

Between the header and the footer sit three numbered sections. The first, Per-Account Line Items, lists each account and what it holds. The second, Data Quality Flags, notes problems in the material that the figures came from. The third, Inferred vs. Read, states where each figure originated. An analyst reading the handoff in order therefore sees the numbers first, then the known defects, and then the provenance of the numbers.